Technicians at an electronics repair chain upload circuit schematics and ask which component sits between two points. The labels are tiny, and the developer's only idea so far is to make Claude Opus 5 think longer about each image, which raises the bill.

Tools are the better investment. Claude Opus 5 is strong at understanding charts, documents and diagrams, as well as at visually replicating UIs and frontends, and its vision performance is strongest when it has tools to iteratively analyze, crop and visually verify its work. For vision tasks, tool use is a more cost-effective lever than thinking alone.

In this product, that means giving the model a tool that crops a region of the schematic, so it can examine a crowded corner, read the label and check its answer visually before replying. Prompt-side vision workarounds tuned for prior models should also be re-validated, since they might be unnecessary.